**Where Anthropic writes inference data in an organization's own cloud account**

An organization on the Claude API can have a bucket in its own cloud account that Anthropic writes inference data into. The writes come from every Workspace to which the bucket is attached, so attachment to a Workspace determines where the data originates. In the beta organization API, such a bucket is called an External Storage, and responses describe it with the `BetaExternalStorage` object.